**Exercise with solutions: a market-research agent's cache numbers**

A company runs an agent on the Claude API that calls web search, a server tool, over many steps. Prompt caching is on, and two teams run the same prompt from separate workspaces. One response reports:

```json
{"input_tokens": 2048, "cache_read_input_tokens": 1800,
 "cache_creation_input_tokens": 248, "output_tokens": 503,
 "cache_creation": {"ephemeral_5m_input_tokens": 148, "ephemeral_1h_input_tokens": 100}}
```

**(a)** How many tokens were written to the cache?
**(b)** The code never requests 5-minute caching. What accounts for the 148?
**(c)** Can the second team read entries that the first team wrote?
**(d)** Why cache this agent at all?

*Solution (a).* The answer is 248. The `cache_creation` object splits writes by lifetime, and `cache_creation_input_tokens` equals the sum of its values, 148 + 100.

*Solution (b).* Server tool results are cached automatically, so an agent using web search can see `ephemeral_5m_input_tokens` writes that it did not request.

*Solution (c).* It cannot. The Claude API isolates caches between workspaces, and so do Claude Platform on AWS and Microsoft Foundry; each workspace there builds its own cache. On Amazon Bedrock and on Claude Models on Google Cloud (Google managed), isolation is by organization only. On no platform does a cache pass between different organizations, even when their prompts are identical.

*Solution (d).* Agentic tool use involves multiple tool calls or iterative code changes, and each step typically means another API call, a pattern whose performance caching enhances. If analysts later chat with the agent at length, caching also lowers cost and latency for those extended conversations, particularly with long instructions or uploaded documents.